**Restore this version in Claude Code server-managed settings**

**Restore this version** is the button that brings back an earlier version of a Claude Code group configuration (Enterprise plans) or of the catch-all, the configuration for members who match no group configuration. Clicking it saves the chosen version's settings as the newest version of that configuration. Members who receive the configuration get the restored settings within about an hour. The exception is keys that apply only at the next launch of Claude Code. The button is used after choosing a version from the version menu on the configuration's **Advanced** tab in claude.ai.